An aquarium's exhibit kiosk software is written in a language with no Anthropic SDK, so its developer needs the bare HTTP request for Claude on Amazon Bedrock. InvokeModel, an API of the `bedrock-runtime` endpoint, can be called directly. This cURL version shows each part to port:

```bash
curl https://bedrock-runtime.us-west-2.amazonaws.com/model/global.anthropic.claude-opus-5-6/invoke \
  --aws-sigv4 "aws:amz:us-west-2:bedrock" \
  -u "$AWS_ACCESS_KEY_ID:$AWS_SECRET_ACCESS_KEY" \
  -H "x-amz-security-token: $AWS_SESSION_TOKEN" \
  -H "content-type: application/json" \
  -d '{
    "anthropic_version": "bedrock-2023-05-31",
    "max_tokens": 1024,
    "messages": [{"role": "user", "content": "How do octopuses change color?"}]
  }'
```

The model ID, `global.anthropic.claude-opus-5-6`, sits in the URL path, and the JSON has no model field. Its `global.` prefix selects the global endpoint. AWS SigV4 signs the request using the access key ID and secret key, while the session token travels in the `x-amz-security-token` header. The body itself carries `anthropic_version`, set to `bedrock-2023-05-31`.